**How SDK-based compaction shapes token usage in a tool-runner loop**

An agent that calls tools resends its whole conversation history on every request, so its input grows with each turn. Compaction counters this growth by swapping the history for a summary. In the Anthropic Python SDK (version 0.74.1 or later, Python 3.11 or higher), it is enabled by passing `compaction_control` to the beta tool runner. For Opus 4.6, server-side compaction is recommended instead. The SDK approach suits older models and cases where a different, cheaper model should write the summaries.

```python
runner = client.beta.messages.tool_runner(
    model=MODEL,
    max_tokens=4096,
    tools=tools,
    messages=messages,
    compaction_control={
        "enabled": True,
        "context_token_threshold": 5000,
    },
)
```

When token usage exceeds the threshold, a summary prompt is injected as a user turn, the model writes a summary inside `<summary></summary>` tags, and the history is cleared. One message remains, and it holds that summary.

The Claude Cookbook tutorial "Automatic context compaction", published November 24, 2025, ran this configuration on a queue of five support tickets. At the first compaction, 31 messages collapsed into 1. Input per turn dropped with them: turn 16 sent 4,934 tokens, and turn 17 sent 1,774.

The reduction is temporary, because new tool calls and results accumulate on top of the summary. In that run, input rose from 1,774 tokens on turn 17 to 4,914 tokens on turn 24, and the runner then compacted a second time, taking the history from 15 messages to 1. A single run can therefore compact several times, and its per-turn input follows a pattern of steady climbs and sharp drops.